**Questions from a developer using Claude Code on a Max or Ultra plan**

*Does my terminal work have its own allowance?*
No. Claude conversations and Claude Code terminal usage are combined, and the total across both interfaces counts toward your plan's limits.

*Which limits are those?*
Max follows the pattern of most paid plans, with a session limit that resets every five hours and a weekly limit. Ultra has a weekly limit, and a verified Ultra account has no five-hour limit. Both plans carry one more weekly limit, specifically for Fable. Weekly limits reset once a week.

*Can I keep coding after I use one up?*
Yes, if you have enabled usage credits, the pay-as-you-go balance offered on Pro, Max, and Ultra. They cover Claude Code terminal usage as well as Claude conversations.

*My plan includes monthly API credits. Will those pay for the extra Claude Code usage?*
They won't. The monthly API credits that come with Max and Ultra are a different thing from usage credits, and they don't apply to usage credits in Claude, Claude Code, or Claude Cowork. Continuing past your plan's limits requires purchasing usage credits.

*I still see a warning that I'm approaching my limit. Did the switch fail?*
Not necessarily. That notification may linger briefly even though your work is continuing. When your next request goes through on usage credits, its text becomes "Now using credits." This depends on usage credits being enabled and funds being available.